The acquisition has signed and wrapped up, and a partner wants the file off her working list without losing what is in it. The matter-workspace skill in the corporate-legal plugin (Anthropic's claude-for-legal repository) handles this with `/corporate-legal:matter-workspace close <slug>`, where the slug is the matter's short name.

The skill has Claude take four steps. It confirms that `matters/<slug>/` exists. It appends a "Closed" entry with today's date to `matters/<slug>/history.md`, the matter's event log. It moves the folder to `matters/_archived/<slug>/`. If the closed matter was the active one, it also sets the `Active matter:` line in the practice-level CLAUDE.md to `none — practice-level context only`. Nothing is deleted: the archived matter remains readable but is no longer active. The skill shows the user what changed and confirms before writing.